**How to halt a running agent session when revoking access isn't enough**

Taking Google Cloud access away from a session's creator leaves the session running, so halting it requires acting on the session itself. Interrupt it, then wait until it reports the status `idle`. Only after that wait, and only if the session is no longer needed, archive it or delete it. No `user.message` event should be sent after the interruption. For Claude Managed Agents on Claude Models on Google Cloud (Anthropic managed), the interruption is sent as a `user.interrupt` event.